The value `2026-10-21` shows up in the Claude API reference's sample curl request for creating an RBAC Group, where it is sent as `anthropic-version: 2026-10-21`. A caller may include or omit that header, since the beta endpoint `POST /v1/organizations/rbac_groups` defines `anthropic-version` as an optional string. The endpoint, named Create RBAC Group, serves Claude Enterprise organizations and no others.